**Q: I log in to Claude Code with `CLAUDE_CODE_OAUTH_TOKEN`. I'm fixing a background session stuck on `Not logged in`, and I assume any terminal tab will do for restarting things?**

No, the shell matters for one step. The fix involves stopping the supervisor (the process that runs background sessions for agent view, which is in research preview) and starting a new one with `claude agents`. When you authenticate through an environment variable such as `CLAUDE_CODE_OAUTH_TOKEN`, that `claude agents` command has to run in a shell where the variable is set.

```bash
claude daemon stop --any --keep-workers
claude agents   # within about a minute, in a shell with the variable set
```

Afterwards, run `claude respawn <id>` for the affected session and resend your message.